`Variant.model` holds the distinct `row.model` values of one version compared in a hillclimb eval. In the hillclimb/v2 `state.json` it is optional and may be a single string or an array of strings:

```ts
model?: string | string[]
```

When it contains more than one model, the report puts a "mixed" chip on that variant. A variant with exactly one model does not meet that condition.